No Claude Code settings file, from a repository's `.claude/settings.json` up to organization-managed settings, can set certain variables through `env`. They take effect only when present in the environment that starts Claude Code. Among them are `CLAUDE_CODE_DISABLE_UNCHECKED_ACTIONS_ERROR`, `CLAUDE_CODE_DISABLE_ULTRAREVIEW_TRUST_CHECK`, `CLAUDE_CODE_DISABLE_MOUNTED_DRIVE_RM_PROMPT`, `CLAUDE_CODE_STRICT_INLINE_SHELL_RM_PROMPT`, `CLAUDE_CODE_DISABLE_INLINE_SHELL_RM_PROMPT`, `CLAUDE_CODE_DISABLE_SUBSTITUTION_RM_PROMPT`, and `CLAUDE_CODE_DISABLE_DANGEROUS_RM_TIMEOUT`. One more launch-only variable needs v2.1.283 or later: `CLAUDE_CODE_DISABLE_POWERSHELL_CMD_RM_DENY`.